Four sticky notes sit unordered on the desk of an engineer whose product writes stock forecasts for stadium food stands: "header", "test", "sign-off", "org". Which goes first?

Her company is on Claude Platform, holds the key and bucket, and answers No to the question about its end users, so one user profile can cover the application under Enterprise Frontier Safeguards (EFS). The notes line up this way:

1. Set up the organization if that isn't done, handling the workspace step in the Claude Console.
2. Get one user profile approved for the whole application.
3. Send its ID on every request in the `anthropic-user-profile-id` header, through the workspace with EFS on.
4. Before real traffic, send test requests and check the bucket for new objects.

On a cloud platform, including Claude Platform on AWS, asking the account team would precede creating any profile.